**Describing your own function to Claude**

Letting Claude call a function of your own through the Claude API takes three pieces of information: what the function is called, what it is for, and what input it takes. Those go into `name`, `description` and `input_schema`, the last written as JSON Schema, and the resulting dict is a custom tool definition. In Python, such dicts are collected in a list that is sent as the `tools` parameter:

```python
tools = [
    {
        "name": "read_file",
        "description": "Read the full content of a document by path.",
        "input_schema": {
            "type": "object",
            "properties": {"path": {"type": "string"}},
            "required": ["path"],
        },
    },
]
```